**`forceLoginMethod: "gateway"` and leftover credentials in Claude Code**

`forceLoginMethod: "gateway"`, pinned in a machine's managed settings, became stricter in Claude Code 2.1.261 (September 4, 2026). Machines with that pin began ignoring a leftover API key or claude.ai login and asking the user to run `/login`. There was an exception by provider: Bedrock, Vertex AI and Foundry sessions were unaffected by the change.